**Chat and session tag reports and the project tag prerequisites**

A report with chat and session tags inherits its first requirements from a report by project tag: access, a tag key, and an Analytics API key. Tagged projects are optional, so an organization with none can still run it. The report also depends on a tag that members can add to chats and sessions. It belongs to the Usage and Cost Analytics API and is in beta for eligible Claude Enterprise organizations.